**Q: We run several PreToolUse hooks in Claude Code, and one rewrites tool input through `updatedInput`. Does the rewrite survive when other hooks respond to the same call? Also, what should I make of a hook exiting 127?**

Claude Code 2.1.326 (November 16, 2026) addressed both points. It improved how a PreToolUse hook's `updatedInput` is kept when more than one hook answers the same tool call, and the rewrite ran in more cases as a result. The note said "more cases", not all, so test your own combination of hooks. The same release improved the error shown when a PreToolUse hook exits with code 127: the message says that the hook's check may not have run. Don't read that exit as a check that passed.